**Q: What does a coder-plus-verifier retry loop look like in code?**

Anthropic's article "Building multi-agent systems: When and how to use them" gives a Python example. A `CodingAgent` gets the tools `read_file`, `write_file` and `list_directory`. A separate `VerificationAgent` gets `run_tests`, `execute_code` and `read_file`, and its prompt tells it to run `pytest --verbose` and mark PASSED only if all tests pass. This loop connects them:

```python
def implement_with_verification(requirements: str, max_attempts: int = 3):
    for attempt in range(max_attempts):
        result = CodingAgent().implement_feature(requirements)
        verification = VerificationAgent().verify_implementation(
            requirements,
            result['files_changed']
        )

        if verification['passed']:
            return result

        requirements += f"\n\nPrevious attempt failed: {verification['issues']}"

    raise Exception(f"Failed verification after {max_attempts} attempts")
```

After each failure, the verifier's issues are appended to the requirements. `max_attempts` defaults to 3, and the function raises an exception once the attempts run out.